# Code review: summarizing Compliance API activities in Python

The function under review turns one entry from the `data` array of `GET /v1/compliance/activities` (the Compliance API activity feed) into a short summary.

```python
def summarize(a):
    t = a.get("type")
    if t == "marketplace_created":
        return a["marketplace_id"]
    if t in ("lti_platform_created", "lti_platform_updated"):
        return (a["lti_platform_id"], a["lti_platform_issuer"])
    if t in ("integration_user_connected", "integration_user_disconnected"):
        return a["token_vault_connect_mode"]
    if t == "magic_link_login_succeeded":
        return "no MFA" if a.get("mfa_method") is None else a["mfa_method"]
```

**Marketplace branch: approved.** `marketplace_created` records that an admin created an organization marketplace, and the tagged ID in `marketplace_id` is required, so direct indexing is safe.

**LTI branch: change requested.** Indexing `lti_platform_id`, the UUID of the LTI platform, works for both types. The platform issuer URL differs: `lti_platform_issuer` is required on `lti_platform_created`, but on `lti_platform_updated` it can be missing or null. Use `a.get("lti_platform_issuer")`.

**Integration branch: change requested.** `token_vault_connect_mode` does not exist on `integration_user_disconnected`, so that case raises a `KeyError`. On `integration_user_connected` it is optional. Read it with `.get()` for connections only. It describes how a token vault credential sign-in was completed: "authorization_server" means an administrator-provided authorization server, and "mcp_server" means a tool server that the organization has not registered as a connector.

**Magic link branch: change requested.** `mfa_method` reports the second authentication factor performed during the login, as "not_used", "unspecified" or null. Labeling `None` as "no MFA" is wrong, because null means that the status is not recorded on this event. An external identity provider may have handled authentication without Anthropic seeing any second factor, or another activity in a multistep login may report it. Activities recorded before the field was introduced may omit it. Return "not recorded" for these cases.